**Reference card: the numbers behind Agent Skills on the Claude API**

An Agent Skill is a folder of instructions, scripts and resources that Claude uses through the code execution tool. Anthropic manages the pre-built Skills, and developers upload custom ones, each with a `SKILL.md` file that opens with YAML frontmatter. Five numbers recur in this work.

**20.** This is the ceiling on Skills in one Messages API request. Those listed together in `container["skills"]` compose, so a complex workflow can draw on several at once.

**30 MB.** A custom Skill upload is measured as the sum of all its files, uncompressed, and must come in under this size. Zipping the bundle does not help: a 12 MB archive that expands to 35 MB is over the limit.

**64.** The frontmatter `name` can run to 64 characters. Its alphabet is lowercase letters, numbers and hyphens. It cannot contain XML tags or the reserved words `anthropic` and `claude`. So `q3-report-builder` qualifies, while `Q3_Report` breaks the case and underscore rules and `claude-reports` uses a reserved word.

**1,024.** The frontmatter `description` has this maximum length in characters. It cannot be empty, and XML tags are barred here too.

**20251013.** This is a date, and it shows the version format for Anthropic's pre-built Skills. Anthropic releases new versions as it makes updates, and naming an exact version keeps a request stable across those releases. The value is a string, so it needs quotes even though it looks numeric. In Python:

```python
container = {
    "skills": [
        {"type": "anthropic", "skill_id": "xlsx", "version": "20251013"},
    ]
}
```